**We pair an executor model with Claude's advisor tool. Should the advisor's tokens be charged at the executor's price in our internal accounting?**

No. Tokens from the advisor belong at the advisor model's rates. The advisor tool is a beta feature on the Claude API that lets the model running your loop consult another model on hard decisions. Once it is enabled, the top-level totals in `usage` are incomplete, because some tokens are reported only in `usage.iterations`. Add up cost across `usage.iterations` instead, and price every `advisor_message` entry at the rates of whichever model served as the advisor.

Compaction has the same effect on reporting: with it enabled, some tokens appear only in `usage.iterations`, so a total built from the top-level fields misses them.